Three outcomes are possible when an operator lists agents through the API and reads the `info`-level log before allowing hosts for beta workload authorization grants on self-hosted Claude Managed Agents. A line that is absent or not `200` calls for a corrected call or log level and another attempt. A line containing `workspace` ends the procedure, since other hosts could be opened, and the release archive's documentation has `config.mcp.allowed_hostnames` rules for that case. Only `200` without `workspace` clears you. The line to read is the `/v1/agents` `request` line.